An alumni association's agent drafts newsletters, emails class lists, posts events to an outside ticketing service and deletes duplicate contact records. All of it goes through one bash tool on the Claude API. The coordinator wants a confirmation prompt on the risky steps only, and the developer needs a way to choose them.

Reversibility is a useful criterion. A draft can be rewritten, while external API calls, sent messages and deleted data are hard to reverse. Those actions are natural candidates for dedicated tools, each with typed arguments, which the harness (the code that handles Claude's tool calls) can gate behind user confirmation. A `send_email` tool is easy to gate, because the harness knows from the call what is about to happen. The bash equivalent is not:

```
bash -c "curl -X POST ..."
```

Emailing, event posting and deletion get their own tools, and drafting stays in bash.